**Turning off remote downloads from a bootstrap server**

An organization that configures Claude Desktop from a bootstrap server can stop users from downloading files out of SSH and WSL Code sessions by adding one nested setting to the response. The setting sits within the `codeSurface` object, as this excerpt shows:

```json
{
  "codeSurface": {
    "remoteFileDownloads": "none"
  }
}
```

The nested key, `remoteFileDownloads`, is read by Claude Desktop 5.1231.0 and later. Its `none` value isn't a security boundary: users can still open those files in the app, and Claude can still read them.